The shared tool library in Anthropic's agent-sdk-workshop, a Python file of Agent SDK tools, accepts a new tool in four steps:

1. Open `02-breakouts/_shared/tool_library.py`.
2. Write an async function decorated with `@tool`, either in a category that fits or in a new block.
3. Register the function with the category's server and in the `TOOL_CATALOG` dict at the bottom of the file.
4. List the category in a breakout's `config.py`, then re-run the breakout.

```python
TOOL_CATEGORIES = ["knowledge", "notifications"]
```